**Ask Claude to continue: a no-token option in Resumable Messages**

Ask Claude to continue is a way to move an unfinished turn forward without a resumption token in Resumable Messages, a Claude Platform beta. Prepare the turn for a new message first, then send a `user` message after the complete blocks. The incomplete block isn't visible to Claude on its own. To let Claude see that text, copy it into a `text` block at the end of the `assistant` message.